To get Claude Tag's help on a conversation already underway in a Slack DM with someone else, the discussion has to move. Keeping the same people involved means accepting Slack's offer of a private channel that includes Claude and mentioning `@Claude` once there. Continuing alone means opening a one-to-one DM and writing to Claude directly. The private-channel offer comes with the Slack notice "Agents can only be added at the start of direct messages."